**Say I declare an integer field with `minimum: 100`. What does Claude literally see after the SDK's structured outputs helper is done with it?**

With most Claude SDK helpers, Claude sees a plain integer whose description now includes `{minimum: 100}`. Two transformation steps produce that result. First, the helper removes constraints that structured outputs doesn't support, with `minimum`, `maximum`, `minLength` and `maxLength` as examples. Second, it adds each removed constraint to the description of the field that carried it.

The limit therefore survives as descriptive text, not as a schema keyword. A helper that validates responses still checks the reply against `minimum: 100` in your code. The Java SDK behaves differently: it doesn't transform schemas, and its local schema validation rejects unsupported constraints.